**Work to finish before the downtime starts**

Not every task in a self-hosted Claude Managed Agents upgrade has to wait for the server to go offline. Unpacking the new archive and copying your settings into it should both be done beforehand. Copy the settings instead of moving them, and don't delete the previous archive or images, so that all three remain available if you need to roll back. These tasks make up preparing the new release.